**Was my credential saved? Handling an unconfirmed add in Claude Tag**

After a call that adds a credential to a Bundle, the Claude Tag API might be unable to say whether the credential was stored. It reports that uncertainty with status `503`, and neither success nor failure should be assumed. Send the same request again: the repeat is safe because it adds no duplicate. In this beta API, open only to Claude Enterprise organizations, the error code that marks the situation is `create_outcome_unknown`.